A list of related tests or a change-impact finding that Claude obtains from an indexed code graph does not guarantee complete coverage, and a semantic match for a symbol counts as a suggestion. Results depend on how much the indexed graph covers. These limits are stated in the Claude Marketplace listing for the Graphify plugin.